A product designer at an events company types a short request: "Put Zoom video in our attendee app." He could mean a Zoom meeting shown inside the app or a video interface built to his own layout, and the wording does not say which.

The partner-built Zoom plugin for Claude, published in the anthropics/knowledge-work-plugins repository, has a rule for unclear requests like this one. The fourth step of "Interview Answer: Routing with zoom-general" reads: "If ambiguous, ask one disambiguation question before locking the chain." The chain is the ordered series of skills that will handle the work. Claude is to ask a single clarifying question, and only when the query is ambiguous, before it commits to that series. In the designer's case the answer matters because embedded meetings route to `zoom-meeting-sdk` and custom video experiences route to `zoom-video-sdk`.